**Q: Can the Ruby LSP plugin for Claude Code format my code, and does it have to be the whole file every time?**

It can format code, and it doesn't have to cover the whole file. The Ruby LSP plugin, which integrates the Ruby Language Server into Claude Code, has formatting support that runs either on save or on demand to keep code consistent.

That support includes range formatting, which formats a chosen part of a file. It also includes on-type completion of `end` tokens, meaning that Ruby's closing `end` is filled in as code is typed. The plugin's Claude marketplace listing describes formatting alongside its analysis features, which surface syntax errors and linting violations inline.